**Design note: moving an agent from injected notes to the Claude API memory tool**

*Current design.* Our agent's memory is hand-built. After a session ends, our code writes entries to a key-value store, and before the next session it pastes them into the first prompt. We therefore decide what deserves saving and when it gets loaded, from outside the agent's reasoning.

*Proposed design.* We adopt the Claude API's native `memory_20250818` tool. The model then chooses what to save, and when, as part of its tool-use loop. It is better positioned for this than our code is, because it knows mid-reasoning which facts matter and when it needs to recall them. The interface also changes from keys and values to full file operations under `/memories`.

*What we take on.* The paths in those operations arrive in tool calls that our application executes, so our backend needs two kinds of safeguard.

The first is protection against path traversal, meaning a path such as `../../etc/passwd` that points outside the memory directory. We will follow the three steps in the Claude Cookbook's Python handler. It strips the leading `/memories`, resolves the rest against the directory chosen as the base, and raises an error whenever the resolved location is not inside that base. All file operations will obtain their paths through this one check.

The second is a pair of size limits, which a production backend should have alongside the traversal guard. One limit applies to any individual memory file and the other to the memory directory as a whole. The Cookbook's sample handler includes neither, so both are additions that we write ourselves.